**Model limit on regional endpoints**

Regional endpoints on Claude Models on Google Cloud (Google managed), the type that routes to one named region such as `"us-east5"`, serve Claude Sonnet 4.6 and earlier models only. Anything newer has to go through a global endpoint (region value `"global"`) or a multi-region endpoint (region value `"us"` or `"eu"`). Claude Sonnet 4.6 (`claude-sonnet-4-6`) falls within the limit, while Claude Sonnet 5 (`claude-sonnet-5`) falls outside it.